Replies from a tutoring app have become slow since its developer began asking Claude to reason through every question, including simple ones such as a capital city.

The technique he is using is chain of thought (CoT) prompting, in which Claude works through its thinking step by step. A reference answer in the evaluation set of the July 2024 Claude Cookbook guide "Retrieval augmented generation" names two factors for deciding whether to use it. The first is whether the task requires in-depth thinking that a human would need to work through. The second is the latency implication of CoT, meaning its effect on response time. He should weigh both for each kind of question: a multi-step word problem passes the first test, while a one-word fact lookup does not justify the wait.